To show how a trial protects participants' privacy and keeps their forms, records, samples and other data confidential, a protocol should set out four things: confidentiality procedures, privacy protections, any special data security requirements, and record retention that follows the sponsor's requirements. In the FDA clinical protocol template included with the clinical-trial-protocol skill in anthropics/healthcare, this material goes under Section 10.1.3, titled Confidentiality and Privacy.